A URL like `https://wiki.abcd1234.tunnel.anthropic.com/mcp` identifies an MCP server behind an MCP tunnel on Claude Platform (research preview). Its `wiki` part comes from the proxy's `routes` map, which directs that name to the server, and `mcp` is the path the server expects. While setting up a Claude Managed Agents session in the Claude Console, you enter `wiki` in **Subdomain** and `mcp` in **Path**, then check the assembled address on the **Resolves to** line.